Each major version line of the Anthropic C# SDK stays with one Claude API version: the version that was current when that major version was released. The arrival of a newer API version does not change this. For example, an application whose `Anthropic` NuGet package is on a major version below 13 continues to send requests under its original API version even though `2026-10-21` exists, since 13.0.0 is the first SDK release to use `2026-10-21`.